A field that may hold null can be written in two ways in a Claude API structured outputs schema for Claude Sonnet 5.6 or Claude Opus 5.6. A plain string field takes `"type": ["string", "null"]`. Where the field involves `const`, `enum` or `allOf`, use `anyOf` and include `{"type": "null"}` among its options. Both forms stand in for OpenAPI's `nullable`, which these two models reject with a 400.